The head of a card issuer's fraud unit needs a number for a budget meeting. His finance director has asked how much more work the team might get through if software took on part of the job of spotting suspicious payments.

One published estimate appears in Anthropic's October 30, 2025 article "Building AI agents for financial services". The article cited McKinsey research showing that financial institutions adopting AI agent workflows in fraud detection could generate productivity gains of 200 to 2,000 percent. AI agents here are autonomous systems that carry out long-running tasks with little intervention. When he quotes the range, he should credit it to McKinsey as cited by Anthropic, tie it to fraud detection specifically, and keep the word "could", since the figure describes a potential gain.